**Which model strings should I search my repo for when moving from Claude Haiku 3.5 or Claude Haiku 3 to Claude Haiku 5.5?**

Look for three IDs in Messages API code: `claude-3-5-haiku-20241022`, its alias `claude-3-5-haiku-latest`, and `claude-3-haiku-20240307`. Each becomes `claude-haiku-5-5`. On Claude Models on Google Cloud (Google managed), the old ID has an `@` in it, `claude-3-5-haiku@20241022`, and it is also replaced with `claude-haiku-5-5`. For Amazon Bedrock, use the Claude Haiku 5.5 ID designated for that platform. An updated JSON request body looks like this:

```json
{
  "model": "claude-haiku-5-5",
  "max_tokens": 16000,
  "messages": [{ "role": "user", "content": "..." }]
}
```

The ID swap is only one step, since tool versions, stop reason handling, and prompts need review too.